The alts-brief skill, part of Anthropic's Claude for Financial Advisors plugin, warns that the alternative-investments platform iCapital may identify a position only by an internal product id, with no fund name, manager or strategy attached. Claude is told not to infer any of those three, whether from the id itself, from a prior brief, or from knowledge of the manager. The skill's reasoning is that "a wrong fund name on a meeting document is worse than a missing one."